**Q: My app asks Claude to summarize a long report, then the user says "focus more on the conclusions" and I send the conversation again. Is Claude redoing work on that second call?**

Yes, if you aren't using prompt caching. Your follow-up request holds three messages: the original request with the long report, Claude's summary, and the new instruction. Claude threw away its preprocessing after the first response, so it has to tokenize the report, create embeddings and add context all over again, on text it analyzed moments earlier. That repeated effort is the inefficiency that prompt caching in the Claude API exists to remove. With caching, the work on the report is saved from the first request and reused on the follow-up.